**Our spend report has line items for Code Review and security features. I thought all of that rolled up under Claude Code?**

Some of it used to. In spend reporting for Claude Team and Enterprise plans, certain activity that was previously grouped under Claude Code now appears as separate line items, and that includes Code Review and security features. Filtering a spend report to Claude Code alone will therefore miss activity that has been split out. If you want a figure comparable to the earlier grouping, add those separate line items to the Claude Code rows.